**Could I end up downloading a half-written file? My plan is to grab each Claude Managed Agents output the moment it shows in the Files API list, but I figured I'd need a separate completeness check.**

No extra check is needed. For a Claude Managed Agents session (beta), an output file that appears in the Files API list has finished uploading, so its presence is the signal that it's ready to download.

The case to handle is the opposite one: a file you expect isn't listed yet. Files that the agent writes to `/mnt/session/outputs/` show up shortly after the write ends, occasionally a few seconds after the session goes idle. When one is missing, pause briefly and list again. In Python, the call to repeat is:

```python
files = client.beta.files.list(
    scope_id="sesn_abc123",
    betas=["managed-agents-2026-04-01"],
)
```